After prototyping a hotel concierge chatbot directly against the Claude API, a developer is asked to move it onto Amazon Bedrock, where the rest of the chain's services run. He copies his configuration over with the model name untouched and wants to know whether that is enough.

It is not, because Bedrock names Claude Opus 4.6 differently. There the model is served on the `bedrock-runtime` endpoint, which means the InvokeModel and Converse APIs, and it takes a Bedrock-style model ID:

```
global.anthropic.claude-opus-4-6-v1
```

The plain ID `claude-opus-4-6` from his prototype belongs to the other platforms: the Claude API, Microsoft Foundry, Claude Models on Google Cloud, and Claude Platform on AWS. That last one is a separate listing from Amazon Bedrock despite the AWS name. To reach Claude Opus 4.6 through InvokeModel or Converse, he swaps in `global.anthropic.claude-opus-4-6-v1`.